**Smart Reports scope changed for a member. Which fields show the groups gained or lost?**

Look at two optional string arrays on the `claude_insights_resource_access_updated` activity, which the Claude Compliance API returns from `GET /v1/compliance/activities`. `added_scim_group_ids` lists the directory groups that the change added to the member's scope, and `removed_scim_group_ids` lists the directory groups that it took away.

The scope here is the member's delegated scope: what that member may run Smart Reports (aggregate analyses of organization usage) on. Both arrays describe the change itself, so read them as additions and removals for the member named in `account_id`. Because both are optional, your parser should accept an activity in which either one is absent.